**All our Claude traffic goes through our cloud vendor's platform. A contractor says we still need a key from platform.claude.com. True?**

Not for that route. When you use Claude through a cloud platform, you authenticate by following that platform's own authentication steps.

The contractor is describing the procedure for the Claude API: signing in to the Claude Console, opening the API keys page, clicking **Create key** to make a Developer API key, and setting it in `ANTHROPIC_API_KEY`. Those steps are for code that calls the Claude API. Follow them if you add a project that does so, and use the cloud platform's steps for the traffic you have now.